Two freelancers are splitting a job for a real estate agency that wants Zoom calls inside its React Native app. Marco handles the mobile code and Lena handles the server. They want to know which guidance covers each half and what order to take it in.

The Zoom plugin for Claude, a partner-built plugin in anthropics/knowledge-work-plugins on GitHub, answers with the skill chain in its "React Native Meeting Embed" use case. The chain has two skills, in this order:

1. `meeting-sdk/react-native`, for the wrapper APIs and platform setup.
2. `zoom-oauth`, for backend token handling.

Marco's work maps to the first skill. Lena's maps to the second, which covers two tokens: the SDK JWT, which the backend issues for the mobile client, and the ZAK, which is used when a host starts a meeting.